`sessions.create()` binds credentials in Claude Managed Agents. Because binding takes place at this call, credentials are needed at session setup, a session being one run of the agent. The earlier work of designing the agent config (tools, skills, model and system prompt) can proceed without them. A design that includes the Linear MCP server, for example, needs its Linear API token at kickoff.